**The colors in the video I inject through the Zoom Video SDK for Windows look off. Could I have mixed up RGB and BGR?**

Yes, that is one of two causes named in the Windows Send Raw Video example of the partner-built Zoom plugin (anthropics/knowledge-work-plugins). Under the common issue "Color Looks Wrong," it attributes the symptom to an RGB/BGR order mismatch or to a wrong YUV conversion. The fix it gives is to verify the color space conversion formula. Injected frames use YUV420 (I420) rather than RGB, and the example's own `RGBToYUV420` converter applies BT.601 formulas to pixels read in BGR order, with blue first:

```cpp
int R = rgb[rgbIndex + 2];  // BGR order
int G = rgb[rgbIndex + 1];
int B = rgb[rgbIndex + 0];
```